An astronomy club's volunteer wants a one-evening trial of an agent that renames telescope images, with its commands running on a disposable machine. He has run `cma-server-admin bootstrap` against a self-hosted Claude Managed Agents server and sees a suggested start command in the output.

For a local experiment, he skips that printed command. In a new shell without `ANTHROPIC_API_KEY`, he runs the three `export` lines from bootstrap and then these commands:

```bash
mkdir -p "$HOME/cma-workspace" "$HOME/.config/cma"
cat > "$HOME/.config/cma/worker.inputrc" <<'EOF'
$include /etc/inputrc
set disable-completion on
EOF
histchars= HISTFILE=/dev/null INPUTRC="$HOME/.config/cma/worker.inputrc" \
  ant beta:worker poll --workdir "$HOME/cma-workspace"
```

The `mkdir` step matters because the worker, which executes the agent's tools, doesn't create its working directory. This worker is for the experiment and nothing else: it holds the environment key and runs every session's tools in one process.